**We want to compare two system prompts in Claude Managed Agents, and back out quickly if the new one is worse. Should we spin up a new agent per run with whichever prompt we're testing?**

Use one agent and its versions. In Managed Agents (beta), every update that changes an agent creates a new immutable version, and a session can be pinned to a specific one with `{type: "agent", id, version}`.

For the A/B test, start some sessions on the version with the old prompt and others on the version with the new prompt, side by side. If the change regresses, versioning also lets you roll back. Calling `agents.create()` fresh on each run gives up both abilities, along with the option to iterate on the agent without breaking running sessions.